An engineering manager oversees a Ruby storefront, a PHP admin panel, a Java billing service, and some Go, Rust, and C++ utilities. Before her team hands tasks to Claude remotely, she wants to know which languages need installing first.

None of these do. Claude Code cloud sessions, which run on a remote VM, have these toolchains pre-installed alongside Python and Node.js:

- **Ruby:** 3.1, 3.2, and 3.3, with gem, bundler, and rbenv
- **PHP:** 8.3 with Composer
- **Java:** OpenJDK 21 with Maven and Gradle
- **Go:** with module support
- **Rust:** rustc and cargo
- **C/C++:** GCC, Clang, cmake, ninja, and conan

Her job is to compare these versions with what each project requires. Her developers can use cloud sessions on Pro, Max, Ultra, and Team plans, or on Enterprise with a seat that includes Claude Code.